A PDF viewer that jumps to the evidence behind a Claude API answer needs the first and last pages of the cited passage. The first is the start value, counted from 1. The last is the end value minus one, because the end is exclusive. A passage found on page 4 alone looks like this:

```json
{
  "type": "page_location",
  "cited_text": "The exact text being cited",
  "document_index": 0,
  "document_title": "Document Title",
  "start_page_number": 4,
  "end_page_number": 5
}
```

Output token counts exclude the `cited_text` string. This PDF citation format is named `page_location`.